Which costs can fairly be taken out of a software company's reported earnings to show how the business normally performs? A vice president preparing M&A due diligence keeps getting different answers from his team. The datapack-builder skill, in the investment-banking plugin of Anthropic's financial-services repository, lists six common normalization adjustments for Claude to document, each with its own treatment. Restructuring charges are added back if they are truly non-recurring. Stock-based compensation is added back per industry standard. Acquisition-related costs are added back, with the amounts specified. Legal settlements or litigation costs call for an evaluation of recurrence risk, meaning how likely they are to happen again. Asset sales or impairments are excluded from operating results. Related party adjustments are normalized to market rates. The treatments differ, so the skill does not handle every unusual item as an automatic add-back.